**Decision guide: three ways to implement Claude Managed Agents, and the one Notion chose**

A team adopting Claude Managed Agents, Anthropic's suite of composable APIs for building and deploying agents at scale, can implement it in three ways:

1. As Claude-branded agents in the team's product.
2. As an unbranded engine behind the team's own agent.
3. As internal agents.

Notion took the first route for its External Agents feature. The reasoning of product manager Eric Liu, given in a Q&A with Anthropic, can be read as a set of questions.

**Are users asking for Claude by name?** Notion's were. Liu called Claude the number one external agent people wanted to use in Notion, which he said wants to be the best collaboration platform for agents and teams. Customers did not want to use one agent to talk to another. They wanted to be in Notion and say, "Claude, help me make this website."

**Does it fit the product's vision?** Liu described Notion's vision as becoming the command center for agents, where teams use their favorite agent natively. He added that people trust the intelligence of the Claude model and the experience.

**Does it cover a gap?** By Liu's account, Notion's own agent is good at using Notion but is not the best at coding, which he said Claude models are very good at.

**How does integration go?** Liu said Notion just pulled in the API and it worked within the product.

**What does the user see?** The session streams from Managed Agents into Notion's client, and users are unaware of it. They see only Claude writing files, writing Notion pages, updating things and commenting, as teammates and other agents do.